**Q: We've shipped plenty of mobile apps. For our Zoom Video SDK Flutter app, I figure we can bundle the SDK secret and mint tokens on the device. Any objection?**

Yes, that plan breaks two of the three rules in the security baseline of the Zoom plugin's Flutter setup guide. The guide belongs to the Video SDK skill of the Zoom plugin, a partner-built Claude plugin in Anthropic's knowledge-work-plugins repository. Its baseline is:

- Never embed the SDK secret in the app bundle.
- Issue short-lived session tokens server-side.
- Validate all session join parameters before the SDK call.

So the secret stays out of the app, and tokens come from your server. The guide also names a backend service for Video SDK JWT (JSON Web Token) generation as a core prerequisite.